A maritime lawyer scans a setup menu of firm sizes and in-house roles and finds nothing that describes her work. The cold-start interview skill of the corporate-legal plugin, in Anthropic's anthropics/claude-for-legal repository, anticipates this. Its examples of practices that don't fit are international arbitration, public international law, amicus-only, academic consulting, pro bono panel, tribal court, military justice and maritime. The skill tells Claude to invite a description in her own words: what she does, who for, what jurisdictions and forums, and what the work looks like. Claude is then to build the practice profile from that free-form description, flagging which template fields were filled, adapted, or left empty because they don't apply. The skill gives its reason: "A profile built from a forced fit is worse than a sparse profile built from what's actually true."